While reviewing a colleague's provisioning script, Tomás notices that it sets up project areas in their Anthropic organization using only a name. He wonders what geographic settings those areas end up with, since the script says nothing about regions.

The script calls the Claude API's Create Workspace endpoint (`POST /v1/organizations/workspaces`), and the relevant parameter is `data_residency`. When a request omits it, the Workspace receives three defaults:

```json
{
  "workspace_geo": "us",
  "allowed_inference_geos": "unrestricted",
  "default_inference_geo": "global"
}
```

`workspace_geo` is the region for workspace data storage, and it cannot change after creation. `allowed_inference_geos` set to `"unrestricted"` permits all inference geos. `default_inference_geo` is the geo applied to requests that omit the parameter. Tomás can confirm these values in the `data_residency` field of the Workspace object that the endpoint returns.